Marta translates for two agencies and uses the same glossary tool for both, logging in with a single Claude account. The tool's developer wonders whether to keep one saved link for each agency she works with.

One is the limit. With signing in with Claude, in beta on Claude Platform, the lasting link between an OAuth app and a Claude account is a sign-in connection. When a sign-in asks only for sign-in scopes, that connection belongs to the user and not to any organization, and a user has at most one sign-in connection with a given app.

The glossary tool should therefore file the link under Marta herself, as a single record, however many agencies she serves. This rule is stated for sign-ins limited to sign-in scopes.